**How to send a retrieved passage and a question in one message with the Anthropic Go SDK**

This recipe uses a Claude API `search_result` block, the content block that carries text you retrieved yourself, so that Claude can answer from it with citations.

1. Create an `anthropic.SearchResultBlockParam` and take its address with `&`.
2. Assign that pointer to `OfSearchResult` in an `anthropic.ContentBlockParamUnion` struct literal. The union is the value that goes into the message as a content block.
3. Put the retrieved passage in `Content` as a `[]anthropic.TextBlockParam`. The field takes a slice of text blocks and not a bare string.
4. Switch citations on with `anthropic.CitationsConfigParam{Enabled: anthropic.Bool(true)}`.
5. Pass the union and a text block holding the question to a single `anthropic.NewUserMessage` call.

```go
client := anthropic.NewClient()

response, err := client.Messages.New(context.Background(), anthropic.MessageNewParams{
    Model:     "claude-opus-5-6",
    MaxTokens: 16000,
    Messages: []anthropic.MessageParam{
        anthropic.NewUserMessage(
            anthropic.ContentBlockParamUnion{OfSearchResult: &anthropic.SearchResultBlockParam{
                Source:    "https://docs.example.com/auth",
                Title:     "Authentication",
                Content:   []anthropic.TextBlockParam{{Text: "Send the API key in the Authorization header."}},
                Citations: anthropic.CitationsConfigParam{Enabled: anthropic.Bool(true)},
            }},
            anthropic.NewTextBlock("How do I authenticate?"),
        ),
    },
})
if err != nil {
    log.Fatal(err)
}
```

Here the request goes to Claude Opus 5.6, identified by the plain string `"claude-opus-5-6"`. The `Messages` slice has exactly one entry, because the search result and the question "How do I authenticate?" are two content blocks of the same user message. The search result is listed first in this pattern and the question follows it.